**Asking for more capacity when exact numbers aren't known**

A language tutoring startup has signed several new schools and needs more room for chat traffic. Its developer keeps postponing the request because the forecast is vague. The app runs on Claude Models on Google Cloud (Anthropic managed), the Anthropic-run Claude API reached through a Google Cloud project.

Rough estimates are fine. In the Claude Console, the developer opens the **Rate limits** page, clicks **Request higher limits**, and fills in every field:

* **Which models?**
* **Peak tokens per minute**
* **What are you building, and why do you need higher limits?**
* **Expected monthly spend**, as a whole number of US dollars
* **Contact email**, with one address

Clicking **Send request** submits it. Organizations with HIPAA readiness enabled, a zero data retention arrangement, or customer-managed encryption keys turned on can't use this form and contact their Anthropic account representative or sales.